A workload that needs more than 200k tokens of context on Amazon Bedrock (`bedrock-runtime`) will not fit Claude Haiku 4.5, Claude Sonnet 4.5, Claude Opus 4.1 or Claude Opus 4.5, since 200k is the context window size for each of them. The larger size on this endpoint is a 1M-token context window, and it belongs to Claude 4.6 and later models.